**Does the Anthropic Go SDK expose error codes on its Error type?**

*As far as I remember, the Go SDK's error value has no structured code, so I've been matching on strings. Has that changed?*

It changed with version 2.6.0 of the Anthropic Go SDK, released 2026-11-04. That release added `ErrorCode` constants to the client and put three new members on `Error`: `Message`, `ErrorCode` and `Details`. With those in place you can compare an error's `ErrorCode` against the constants instead of parsing text. On the API side, 2.6.0 also brought error details types and new error type values. One unrelated addition landed in the same version: an `ids` filter for listing workspaces. If your module is pinned below 2.6.0, upgrade before relying on these fields.